Thinking gets cached on the Claude API without a breakpoint of its own: a `cache_control` marker on any later block covers the thinking before it. Logic that adds breakpoints automatically should therefore skip thinking blocks and choose a block further on. Marking the thinking block itself produces a 400 `invalid_request_error`:

```text
messages.{i}.content.{j}.thinking.cache_control: Extra inputs are not permitted
```